`context.uiState.get` and `context.uiState.set` work together as a read-modify-write sequence for listeners in the UI State and Components Specification of the email-agent demo (anthropics/claude-agent-sdk-demos). The TypeScript listener reads the persistent state stored under `'financial_dashboard'`, substitutes an initial object if the read returns null, changes that object, and saves all of it back.

```typescript
const stateId = 'financial_dashboard';

let state = await context.uiState.get<FinancialDashboardState>(stateId);
if (!state) {
  state = { expenses: [], income: [], categories: {}, monthlyTotals: {} };
}

state.expenses.push(item); // item: the new expense record

await context.uiState.set(stateId, state);
```